**Q: If a team asks to use AI on customer records, does the claude-for-legal triage skill do anything about the privacy side?**

Yes. The use-case-triage skill in the ai-governance-legal plugin, part of Anthropic's claude-for-legal repository, classifies proposed AI use cases, and its Step 5 covers handoffs to other plugins. When a use case involves personal data, whether employee, customer or behavioral data, the skill tells Claude to flag a privacy handoff. The flag says that a PIA (privacy impact assessment) is likely required in addition to an AI impact assessment. It then points to a command for running the PIA in parallel, if the privacy-legal plugin is installed:

```
/privacy-legal:pia-generation [use case]
```